**Did incognito chats go away when chat and Cowork merged?**

*I started one and asked for a spreadsheet file, and I didn't get a file. I figured incognito must be broken or discontinued now.*

Incognito chats still work in the unified Claude experience, where chat and Claude Cowork share one conversation. They come with two restrictions: Claude can't create files in an incognito chat, and it can't run code in one. Your spreadsheet request needed a file to be created, which explains the result. For work that should come back as a finished, editable file, such as a report, spreadsheet, or presentation, ask in a regular conversation instead of an incognito one.